**The add context (optional) row in Claude Code's rewind menu**

**add context (optional)** marks the place in the Claude Code rewind menu where you type instructions that steer what a summary focuses on. After opening the menu with `/rewind` and selecting a prompt, move to a **Summarize** option with the arrow keys so that it is highlighted. Type your instructions in that row and press `Enter`. If you select the option with its number key instead, summarizing starts immediately and no instructions are included.